An IT director at a regional manufacturer has a small team that goes home at six and takes weekends off, and she asks whether security work has to stop when they do. With Tenable Hexa AI, the agentic AI engine of the Tenable One Exposure Management Platform, it does not have to. The product's Claude Marketplace listing calls this capability "always-on risk reduction." Users set autonomous routines, and those routines execute critical exposure management tasks even when the team is offline. The listing presents this as a way of staying ahead of threats during those hours. For the director, the step is to have her team set up the routines, which then run on their own through the evenings and weekends.